Villagers in a role-playing game speak lines generated by Claude, and the studio wants them to answer sooner. An engineer has run a latency search that settled the model and `effort`, and now asks whether the team's eval hill-climbing loop (run the eval, make one change, rerun, repeat) can be thrown away.

It should stay, because it has two jobs in latency work. The first is its saved state: the loop keeps its record on disk, so the work survives interruptions across sessions and the history of what was tried stays visible. The second is prompt text. Once the latency search has fixed model and effort, the loop is the tool for climbing wording changes, such as trimming the villagers' system prompt, one round at a time. The order matters: the search fixes model and effort first, and prompt climbing follows.